**`advisor-tool-2026-03-01`**

`advisor-tool-2026-03-01` is the beta header required for the advisor tool on the Messages API. The advisor tool is the beta Claude Platform feature that lets an executor model consult a higher-intelligence advisor model mid-generation. The header is a different identifier from the tool type: a Messages API request carries the header and also includes a tool of type `advisor_20260301` in `tools`.